"File frame" is the name of the request that Anthropic sends to an organization's AI security server during an Inference hooks file check on a claude.ai upload (beta, Claude Enterprise). It holds:

* the file's metadata and sensitivity labels
* the member's ID, email address and group names, each when available
* the app that the member used
* the conversation ID, if the app sends one

The file's content is added only when **Send file content** is on.